**`auth_token` keeps the identity of its origin**

`auth_token`, an argument of the Anthropic Terraform provider block, doesn't create a credential category of its own, and neither does the `ANTHROPIC_AUTH_TOKEN` environment variable. On the Claude API, a token supplied either way is treated as the credential it came from when deciding which resources it can manage. A token taken from a login, for example, follows the rules for logins. Tokens obtained through the federation environment variables are handled as federation profiles.